Message thread requests can be blocked for Claude API organizations under Legacy ZDR or EFS ZDR, the legacy and the beta Enterprise Frontier Safeguards forms of zero data retention. Some `/v1/messages` requests that include `thread` come back with a `400` `thread_unsupported_request` error. The alternative is to send the full conversation without `thread`. Using message threads has no effect on your use of other ZDR-eligible features.